**Is schema-following output limited to Opus? I'd like to use a Haiku or Sonnet model on the Claude API.**

Structured outputs, which make Claude's responses follow your schema, are not limited to Opus. These models support them:

- **Haiku:** `claude-haiku-5-5`, `claude-haiku-4-5-20251001`
- **Sonnet:** `claude-sonnet-5-6`, `claude-sonnet-5-5`, `claude-sonnet-5`, `claude-sonnet-4-6`
- **Opus:** `claude-opus-5-6`, `claude-opus-5-5`, `claude-opus-5`, `claude-opus-4-8`, `claude-opus-4-7`, `claude-opus-4-6`, `claude-opus-4-5-20251101`
- **Fable:** `claude-fable-5-2`, `claude-fable-5-1`, `claude-fable-5`
- **Mythos:** `claude-mythos-5-2`, `claude-mythos-5-1`, `claude-mythos-5`, `claude-mythos-preview`

Check the version before you build, though. Claude 5.5 and earlier models have separate structured outputs guidance, so follow that guidance if your chosen model belongs to that group.